File content fetched from the Claude API need not be JSON, so the Anthropic Java SDK hands it over as a binary response. The type for responses that aren't necessarily parsed as JSON is `HttpResponse`, found in `com.anthropic.core.http`. To request a file, identify it with its ID as a plain string, or pass a params object instead. Both arguments are accepted by the same method on an `AnthropicClient`: `client.files().download(...)`.

```java
import com.anthropic.core.http.HttpResponse;

HttpResponse response = client.files().download("file_abc123");
```